**Choosing a default folder for new SSH sessions in Claude Desktop**

New sessions on a pre-configured SSH connection can open in a folder that the administrator picks on the remote host, such as `~/projects`. The path is written beginning with either `~/` or `/`, and each user is still asked to confirm trust in that folder. This needs Claude Desktop 20.12914.0 or a later version, and it is set by adding the field `startDirectory` to the connection's entry in `sshConfigs`:

```json
"startDirectory": "~/projects"
```